A tax-preparation helper for freelancers asks a second model for guidance on unusual deductions, and its finished returns are checked against stated criteria. After turning on async tools, the developer expects both of those side processes to use them too.

They don't. In Claude Managed Agents (beta, header `managed-agents-2026-04-01`), async tools don't apply to an advisor's thread or to the thread of an outcome evaluation, even though advisors and defined outcomes are both supported in sessions with async tools.

The consulting thread has its own behavior to plan for. While it consults the advisor model, its status remains `running`, and a message can wait until the advice arrives. If a freelancer types a correction at that moment, the interface should show the agent as busy rather than report a failure.